**Is there a ready-made snippet for writing a new MCP tunnel connect token on Docker Compose, and how do I verify the write?**

For a Claude Enterprise tunnel, run this from the install's deployment directory:

```bash
(
  sudo -v && printf 'Connect token: ' && read -rs TOKEN; echo
  [ -n "$TOKEN" ] && printf %s "$TOKEN" |
    sudo install -m 0400 -o 65532 -g 65532 /dev/stdin data/connect-token &&
    sudo ls -l data/connect-token
)
```

It prompts for the token and stores it in `data/connect-token` with mode `0400`, owned by user and group `65532`. The closing `sudo ls -l` is your check: the listing should show the current time and a size above zero. The tunnel client must then be recreated to use the new token.